**One proxy, two clusters, two different edits**

A property management firm has two Helm installs of an MCP tunnel for Claude Enterprise: one running in production and one not yet deployed. Both use the chart's egress policy, which governs the stack's outbound connections, and both must allow the same forward proxy. The engineer hopes to apply one edit twice.

The cases differ. The new install gives `anthropic` the proxy's IP ranges and port:

```yaml
networkPolicy:
  egress:
    enabled: true
    anthropic: {port: 3128, cidrs: [10.20.0.15/32]}
```

On the running stack, a new `anthropic` value can cut the old pods' connections. He leaves it unchanged until a second egress policy change and adds the proxy under `mcpServers` with its `cidr` and `port`:

```yaml
    mcpServers:
      - {cidr: 10.20.0.15/32, port: 3128}
```

His MCP servers need entries too, including those in the release's namespace, because the first entry ends the default rule that allows pods there.